Someone who runs several related tasks in Claude Cowork, and wants them to share files, context, instructions, and memory, can collect them in a classic project. Such a workspace behaves in Cowork just as it does in Claude. Work can continue on another device, because new Cowork projects are stored in the person's Claude account. Team and Enterprise users who don't have Chat and Cowork unified turned on should expect a limit: if they build the project from a folder already on their computer, it remains on that machine only and is not saved to their Claude account.